**Buffer in the Claude Marketplace**

Buffer is a social media tool that covers three stages of posting: planning content, scheduling it and analyzing how it did. It has a listing in the Claude Marketplace at claude.com/marketplace/plugins/buffer, where an "Add to Claude" link appears under the tagline "Plan, schedule and analyze your social media posts." A user connects Buffer one time, and from then on Claude can work across every channel in that user's Buffer account.

The listing says that Buffer "works with all major social media networks" and names twelve of them: Instagram, Facebook, LinkedIn, X, TikTok, YouTube, Pinterest, Threads, Bluesky, Mastodon, Google Business Profile and Substack.

One thing a connected user can ask Claude to do is convert existing material into social media content. Four kinds of input are named: notes, docs, blog posts and meeting transcripts. Claude can turn any of these into posts for each channel, so someone whose Buffer account includes several networks can start from one blog post and request a post for every one of them.

Buffer describes its intended users in the same listing. It is built, the listing says, for small businesses, creators and marketing teams who want two things: to post to social media consistently, and to get better insights into their content.